Before switching on a model that rates pull requests, Oluwaseun, a GitHub administrator at a game studio, asks what it could change in the repository. A colleague also wants it to leave a short note on each pull request, and he can't see how that fits with read-only access.

Both hold for a custom (`repo/`) classifier in Claude Approvals, a public beta for Team and Enterprise organizations. A classifier answers a question about a change so that an approval rule can use the answer. Its session's GitHub access is read-only. Writing happens indirectly: where `tools` in the classifier's `def.yml` lists an entry that writes, the run records what it asks for, and Approvals can carry it out after the run.

For the note, the entry is `comment`, which allows one comment of up to 5,000 characters. A pull request author's text can steer how a run uses such tools.